**What does the Reprise plugin on the Claude marketplace actually do?**

Reprise is a plugin for building product tours and live sales demos. Its listing, at claude.com/marketplace/plugins/reprise, carries the tagline "Build product tours & live sales demos" and describes two actions behind that: the plugin injects demo data, and it captures screens. According to the listing, the result of those two steps is an interactive product demo. The page offers an "Add to Claude" link and names the plugin's tools, which begin with either `clone_` or `injection_`.